# What an `anthropic_access` record reveals, and what it holds back

Access Transparency is the Claude Platform feature that records human views of an organization's covered content by Anthropic personnel. Each record is an activity on the Compliance API Activity Feed whose `type` is the string `"anthropic_access"`. It carries the standard Activity fields, and further fields describe the accessor, the reason (`reason_code`), the moment of access (`accessed_at`), the content (`resource_details`), and the owning organization and workspace.

These five fields come from a sample event for a safety review of a single message:

```json
{
  "id": "activity_013b013744txqZtFHLUaRqLr",
  "resource_details": { "type": "message", "id": "msg_1234ABCD" },
  "accessor_department": "Safeguards",
  "reason_code": "safety_review",
  "transparency_log_leaf_index": 41
}
```

The accessor is described at the level of a team. The `accessor_department` string names the Anthropic team that performed the access, here `Safeguards`. The person is withheld: on every event, `actor` is `{ "type": "anthropic_actor", "email_address": null }`, and the identity of the individual employee is not disclosed.

Content is identified through `resource_details`. Its `type` is an enum that currently has the single value `message` and can be extended to other resource types in the future. Its `id`, a string or null, identifies what was viewed, which is `msg_1234ABCD` above.

A third member, `resource_details.parent`, is defined for the identifier of the content's parent, for example the ID of the conversation that contains a message. Resources with parents aren't supported yet, so the field is `null` or left out. The full sample event leaves it out, and it also has no `workspace_id`, `workspace_uuid` or `user_profile_id`. The number 41 is the event's zero-based position in the organization's transparency log (beta).